**Q: New to Claude Approvals here. What is a "classifier", and why would I want one in my approval rules?**

A classifier answers a question about the change in a pull request. Each one consists of three things: a name, a question, and the set of answers that it can give. Typical questions are whether Code Review passed or how risky the change is.

The benefit is that a rule in your policy file, `.claude/approvals.yml`, can depend on the answer. Suppose you normally want two people to approve. You can keep that requirement and drop it to one approver when a classifier rates the change as low risk. Claude Approvals, classifiers included, is in public beta for organizations on Team and Enterprise plans.